Miriam, a release engineer, reviews any automation that touches her repositories. Her question about the new security job is which git commands it issues and whether it can change history.

The ci-review skill, which the GitHub Action of the Claude Security plugin for Claude Code runs, uses git only to read and writes nothing through git. Commands are typed plainly from the repository root, with no `-C` option and no variables set in front. The skill gives two reasons: the job's environment already carries git's settings, and Claude Code may refuse any other spelling. Where another text spells git with variables in front or with `-C`, the skill calls for the plain form.

It lists files and reads a file at a revision with these commands, and not with `ls-tree`:

```
git ls-files
git show <rev>:<path>
```